# Decision guide: what may change in a `tools/list` result?

Under Model Context Protocol (MCP) version 2026-07-28, clients discover tools with the JSON-RPC method `tools/list`, which may carry a `cursor` in its `params`. The operation supports both pagination and caching. Besides the `tools` array, the specification's example result includes these fields:

```json
{
  "resultType": "complete",
  "nextCursor": "next-page-cursor",
  "ttlMs": 300000,
  "cacheScope": "public"
}
```

A server that has declared the `tools` capability MUST respond with the set of tools currently available to the requesting client. The table shows which variations in that set are acceptable.

| The server wants to | Verdict |
|---|---|
| Return no tools at all | Allowed, because the set MAY be empty. |
| Add or remove tools over time | Allowed, because the set MAY change. |
| Return only what the caller's granted scopes permit | Allowed, because the set MAY vary by the authorization on the request. |
| Give each connection its own set | Forbidden, because the set MUST NOT vary per-connection. |
| Alter the set because of another request on the connection | Forbidden, because the set MUST NOT vary through such side effects. |
| Reorder an unchanged set | Discouraged, because the order SHOULD be deterministic. |

The line between the third and fourth rows depends on where the deciding information lives. Credentials are input to each request and aren't connection state, so they can legitimately shape the answer.

Ordering matters for two reasons. When an unchanged set always comes back in the same sequence, clients can cache the tool list reliably. LLM prompt cache hit rates also improve when those tools are included in model context.